**Why a specific Claude API error handler never runs**

When a handler for one precise Claude API failure stays unused while a general one fires, check which was written first. Java, PHP and Ruby SDK classes catch their subclasses, and Rust takes the first matching arm, so a broad handler placed early absorbs the case. Moving the specific class up fixes it, as in this PHP example:

```php
try {
    // Claude API call
} catch (\Anthropic\EnforcedSpendLimitReachedException $e) {
    // narrower class first
} catch (\Anthropic\Core\Exceptions\RateLimitException $e) {
    // broader class second
}
```

Go has no parent or child error classes to arrange: you compare fields on its one type, `*anthropic.Error`.